At least 90 days of orders with line items, or 400 days when seasonality is in scope, make up the sales history that is read from a Shopify store. Stock is read for each variant at each location, and cost, price and vendor come from product and variant records. That is the pull specified by the inventory-planner skill in Anthropic's Small Business plugin, which ranks Shopify as its preferred place to get sales and stock data.